**Counting unconfigured options after a plugin install**

A script that installs Claude Code plugins may need to know whether any of a plugin's `userConfig` options still lack a value. From version 2.1.323 (November 12, 2026), the JSON result of `claude plugin install --json` carried that number. It counts only the options that remain unset, and the field holding the count is named `unsetOptionCount`.